The team behind a concert-venue seating assistant has pasted the same audit line into every method of its browser driver, and each new method needs another paste.

One override replaces all of them. In the beta browser toolset of Anthropic's Python and TypeScript SDKs, before and after hooks come from overriding `execute` and calling the parent's `execute`. In Python:

```python
class AuditedBrowser(MyBrowser):
    def execute(self, context, name, input):
        log.info("starting %s", name)
        result = super().execute(context, name, input)
        log.info("finished %s", name)
        return result
```

`MyBrowser` is the team's driver and `log` its logger. The same pattern suits timing calls or redacting results.

A side effect needs handling first. Once `execute` is overridden, the SDK counts every member (browser action) as implemented, so the team must use `configs` to turn off members that `MyBrowser` can't serve.